An inference worker that authenticates to Claude Platform through Workload Identity Federation runs under a non-human identity. Creating that identity in the Python SDK takes a name and the `developer` organization role, sent with an `org:admin` access token. The returned object has an ID starting with `svac_` and reports `"type": "service_account"`. This resource is the service account, and the method is `client.organization.service_accounts.create`.

```python
client = anthropic.Anthropic()

worker = client.organization.service_accounts.create(
    name="inference-worker", organization_role="developer"
)

print(f"id: {worker.id}")
print(f"name: {worker.name}")
```